**Testing whether a Claude response can be resumed**

To decide whether a turn can be resumed, look for the exact type `available`, which comes with a token:

```json
{"type": "available", "token": "..."}
```

Merely ruling out `unavailable` is not enough: a refusal can carry `available_on_other_model`, and further types may be introduced. The object to inspect is `stop_details.resumption`. Its parent, `stop_details`, is present on each response once a Claude API request enables Resumable Messages, which is in beta.